`perTaskStopAffordance` is an option added in version 0.3.246 of the Claude Agent SDK for TypeScript that changes the reach of `interrupt()`. When it is set, `interrupt()` aborts only the current turn and keeps background agents and workflows running. When it is not set, they stop. One-shot string prompts are an exception: for those, background agents and workflows stop on interrupt as well.